"Be helpful," used as nearly the whole of a system prompt, is the pitfall that the customer-support breakout in Anthropic's agent-sdk-workshop repository demonstrates. The breakout's lazy prompt contains no step to look up the customer, search the knowledge base or record reasoning. With nothing else to go on, the breakout's agent reads "be helpful" as "give the customer what they asked for." On ticket T-1050 that means refunding a $149 charge that a past-due customer did owe.